**Am I right that the Wix plugin for Claude already knows Wix's own UI components? I want my admin screens built with them.**

Yes. The Wix plugin for Claude includes knowledge of the Wix Design System, abbreviated WDS, which is a component library. The plugin's listing calls this knowledge deep and says it is there for building polished admin interfaces. Alongside it, the plugin offers what the listing calls "reference-driven API discovery for Wix SDKs", meaning that it finds the APIs in Wix's software development kits by working from reference material.